**I've never built a Zoom chatbot and would love something that walks me through it. Which of Zoom's example projects should I open first?**

Open `chatbot-nodejs-quickstart`, at https://github.com/zoom/chatbot-nodejs-quickstart. The sample selection guide in the Team Chat reference of the partner-built Zoom plugin for Claude recommends it in three situations: you are new to Zoom chatbots, you want a tutorial series, or you need step-by-step guidance. The same reference rates this Node.js project as Beginner, marks it "Start here," and describes it as an official tutorial series of 9 episodes running from setup to advanced features such as slash commands, threaded replies and message scheduling.